# Self-test: agent builder or session builder? (Claude Managed Agents, Java)

Claude Managed Agents (beta) separates the agent, a persistent definition created once, from the sessions that reference it. For each item, decide whether the Anthropic Java SDK call belongs on `AgentCreateParams.builder()` or `SessionCreateParams.builder()`.

1. The tools of an MCP server declared under the name `"github"`
2. Credentials for that server
3. The default permission policy and disabled web tools
4. A reference to a particular agent version

**Answer 1: agent.** Add an MCP toolset whose `mcpServerName` equals the `name` given to `addMcpServer`.

**Answer 2: session.** The agent declares the server without authentication. Credentials for the server's URL live in a vault, and the session attaches one or more vaults with `addVaultId`.

**Answer 3: agent.** Both settings belong to the agent toolset, which can sit beside the MCP toolset through a separate `addTool` call. The model is set on the same builder.

```java
.model(BetaManagedAgentsModel.of("claude-opus-5-6"))
.addTool(BetaManagedAgentsAgentToolset20260401Params.builder()
    .defaultConfig(BetaManagedAgentsAgentToolsetDefaultConfigParams.builder()
        .permissionPolicy(BetaManagedAgentsAutoPolicy.builder().build())
        .build())
    .addConfig(BetaManagedAgentsWebFetchToolConfigParams.builder().enabled(false).build())
    .addConfig(BetaManagedAgentsWebSearchToolConfigParams.builder().enabled(false).build())
    .build())
.addTool(BetaManagedAgentsMcpToolsetParams.builder()
    .mcpServerName("github")
    .build())
```

Turn a web tool on only when the described job needs the web.

**Answer 4: session.** `BetaManagedAgentsAgentParams` carries both the ID and the version. With `agent`, `environment` and `vault` already created, the session builder reads:

```java
.agent(BetaManagedAgentsAgentParams.builder()
    .id(agent.id())
    .version(agent.version())
    .build())
.environmentId(environment.id())
.asyncTools(BetaManagedAgentsSessionAsyncToolsEnabledParams.builder().build())
.addVaultId(vault.id())
```